A workshop facilitator wants a small app that saves each finished Zoom whiteboard as a file for her attendees. The app has to request the file, wait until it is ready and then fetch it, and her developer asks which permissions those three steps take.

The answer is in `granular-scopes.md`, the granular OAuth scopes reference in the oauth skill of the partner-built Zoom plugin in Anthropic's knowledge-work-plugins repository. It pairs each Zoom API endpoint with its scopes, which are permission strings. Creating a whiteboard export is a write operation, listed with `whiteboard:write:export` or `whiteboard:write:export:admin`. Getting the export generation status and downloading the export share the same read scopes: `whiteboard:read:export` and `whiteboard:read:export:admin`. The three steps therefore involve two scope names, one for writing and one for reading, each also available with the `:admin` suffix.